**Q: I've been prototyping with read-only tools on the Claude SDK tool runner and it's been lovely. Next up is a tool that issues refunds. Anything change?**

The risk changes. The tool runner, a beta SDK feature that drives the tool loop, executes your functions automatically whenever Claude requests them. A refund tool would therefore run as soon as Claude calls it. For tools with side effects, such as financial transactions, sending emails or modifying databases, validate the inputs before acting on them, and put destructive operations behind human approval. The recommended place for that approval is a manual loop, with the check inline before the function is called. If you stay on the runner, the way to gate depends on your SDK language.